# How Claude Code reports a failing mod

In Claude Code, a mod is code that a plugin loads as a hooks module, and its hooks can add a command, draw something, or change behavior. A failure in that code does not end your session. If the module fails, or a single hook fails, Claude Code skips the failing piece and carries on. A broken mod can therefore look exactly like a mod that does nothing.

The evidence is one line that names the mod. Claude Code writes it in cases such as a code error that prevents the mod from loading, a hook that was skipped, or a refusal by another mod. The line has three possible destinations, which are the transcript, the debug log and stderr, and the type of session decides which one receives it.

**Sessions that hot-reload a plugin directory.** Two kinds of session belong here: an interactive session launched with `--plugin-dir`, and a session where hot reloading is on for mods that Claude wrote. The report is a dim line in the transcript.

**All other interactive sessions.** A session running a mod installed from a marketplace is a typical case. Here the report goes to the debug log, which you get by starting the session this way:

```shell
claude --debug
```

**Non-interactive runs.** When you run `claude -p` with `--plugin-dir` in the default text output format, the report is written to stderr. One case differs: if another mod refused yours, that line is sent to the debug log instead of stderr.